Before recommending anything to her volunteers, the coordinator of a community food bank wants the complete list of actions Claude could take in their slide software on the shared Mac. A general description is not enough for her.

PowerPoint (By Anthropic), the extension that lets Claude control Microsoft PowerPoint on macOS, provides 11 tools. A tool here is a named action that the extension makes available to Claude:

- `create_presentation`
- `open_presentation`
- `add_slide`
- `get_slide_content`
- `set_slide_title`
- `add_text_to_slide`
- `insert_image`
- `delete_slide`
- `save_presentation`
- `close_presentation`
- `export_pdf`

These tools support the extension's stated purposes of presentation creation, slide management and content editing. The coordinator should also tell volunteers that the extension works through AppleScript automation and needs the user's explicit permission, given through macOS security prompts, before it accesses PowerPoint.